**How do I find my token limit from response headers when using the OpenAI SDK with Claude?**

*Fairly new to rate limiting here. A snippet I copied reads `x-ratelimit-limit-tokens` to learn the token ceiling, but I get nothing when the base URL is `https://api.anthropic.com/v1/`. Does Claude just not report it?*

The token limit is reported under a different name. Requests sent this way go through the Claude API's OpenAI SDK compatibility layer, and that layer puts the token limit in the `x-ratelimit-tokens` header. OpenAI's `x-ratelimit-limit-tokens` header is not returned, which explains the missing value. Change the snippet to read `x-ratelimit-tokens` for Claude calls.